The Agent Proxy is the component that injects the credential for a Claude Tag Google service-account connector. The injection happens at the network boundary, outside the sandbox. An admin sets up this kind of connector through the **Custom connector** entry, choosing the credential type **GCP access token (with Service Account Key)** and supplying the JSON key file from Google Cloud Console.